# Lecture notes: the project as a dependency graph

Think of each Claude API resource file as a node, and each relative path inside it as an edge. `ant apply`, a command of the `ant` CLI from version 1.30.0, reads those edges. Wherever the API wants another resource's ID, the author writes the path to that resource's file; the command works out the creation order and substitutes the real IDs. No one copies IDs or sequences the files by hand.

**An edge between agents.** In `agents/lead.md`, the lead delegates to an agent defined in a sibling file:

```markdown
---
name: Engineering lead
model: claude-opus-5-6
multiagent:
  type: multiagent_20261001
  subagents:
    type: enabled
    predefined_agents:
      - ./reviewer.md
---

You coordinate engineering work. Delegate code review to the reviewer.
```

The lead depends on the reviewer, so the reviewer is created first. This edge has a version condition: paths under `multiagent.subagents.predefined_agents`, and likewise under `multiagent.workflows.predefined_agents`, require CLI 1.40.0 or later.

**Three edges from one node.** The frontmatter of `deployments/nightly.md` includes:

```yaml
agent: ../agents/reviewer.md
environment_id: ../environments/cloud.yaml
resources:
  - path: ../memory_stores/review-notes.yaml
    access: read_write
```

The agent, the environment and the memory store all come before the deployment. On the wire, `agent` is sent as `{type: agent, id, version}` and `environment_id` as the environment's ID.

**Fields that are not edges.** The same deployment has a `schedule` of `type: cron`, with `expression: "0 3 * * *"` and `timezone: America/Los_Angeles`. Its prose, "Review any open pull requests. Start with the oldest.", becomes the message that starts each session. Neither refers to another file, so neither affects the order.